The `actions` component of a Zoom Team Chat message card displays clickable buttons that trigger webhooks. As the Zoom plugin's message card reference in Anthropic's knowledge-work-plugins repository shows, the buttons are listed in an `items` array. Every entry in that array has three properties: `text` for the label, a `value`, and a `style`.

```javascript
{
  "type": "actions",
  "items": [
    {
      "text": "Approve",
      "value": "approve",
      "style": "Primary"      // Primary, Danger, Default
    },
    {
      "text": "Reject",
      "value": "reject",
      "style": "Danger"
    }
  ]
}
```